**Artifact improvements in Claude Code 2.1.273**

Artifacts got two reliability and efficiency improvements in Claude Code 2.1.273 (September 15, 2026). Artifact database writes became finer-grained: an update could remove one field without rewriting the whole document. Artifact publishing became more tolerant of network drops: when a publish lost its connection after it had reached claude.ai, it was re-sent safely, where earlier it could fail or create a duplicate version.